# Choosing between `tool_runner` and a hand-written tool loop in Python

An agentic loop is the code that calls Claude, runs the tools Claude asks for, sends back the results and repeats until an answer arrives. The Claude Cookbook notebook on giving Claude a zoom tool, published November 22, 2025, built this loop twice with the Anthropic Python SDK. The zoom tool crops a region of an image and returns it magnified.

**Use `tool_runner` when convenience is enough.** The runner is an SDK helper, and nothing it does is out of reach of plain `client.messages.create` calls. The notebook's runner version limits itself to 20 iterations and to 5 re-entries after a paused turn.

**Write the loop yourself when you want to own the edge cases.** Four of them come up: a turn that hits the token cap while holding a tool call, a long turn that the server pauses, a token-capped turn with neither text nor a tool call, and a call to a tool name that does not exist.

The manual function, `ask_with_zoom_tool_manual`, repeats one request, where `ZOOM_TOOL` is the tool definition and `messages` is the growing transcript:

```python
while True:
    response = client.messages.create(
        model=model, max_tokens=8192, tools=[ZOOM_TOOL], messages=messages
    )
```

After each response it tests three conditions in sequence: a `pause_turn` stop reason, the presence of `tool_use` blocks, and a `max_tokens` cutoff with no text. If none applies, it returns the final text.

**Know the difference before you ship.** Both versions behave alike in the common path, but the manual one has no limit on iterations or on pause-turn re-entries. It keeps going until the model stops, so production code needs a cap that you add yourself.